The term "settle events" in Claude Managed Agents covers `user.tool_confirmation`, `user.tool_result`, `user.custom_tool_result` and `user.interrupt`. They resolve work already in progress and start nothing new, which makes them the only events that a session accepts while it is at its budget cap, the hard ceiling on list-price spend. Sending one does not resume the session; only changing or removing the budget does.